`inference.model_id_overrides` pairs a model ID with the exact ID that the provider expects from a self-hosted Claude Managed Agents server. For `foundry`, the value side of each pair is a deployment name:

```yaml
<model ID>: <deployment name>
```

For `bedrock` and `vertex`, the value is the provider's exact model ID. The map works with those three providers only, has no default, and can be written only in the settings file.